Every Monday, Hugo, an operations lead at a logistics company, sets himself a reminder to ask for the same roundup in his team's Slack channel. He also tries to watch that channel for one recurring kind of event so that he can respond, and he sometimes misses it.

Both chores suit Claude Tag, where Claude belongs to the Slack workspace as a member and works in channels it has been added to. Claude is not limited to answering one tagged request. It can run routines, which are jobs that happen on a schedule, and that matches Hugo's Monday roundup. It can also hold a standing responsibility, acting when something happens in the channel, which matches the event he keeps watching for. The starting point is adding Claude to the channel with `/invite @Claude`.